**Honest beginner question: when would I bother resuming a Claude Agent SDK session by ID instead of just sending a new prompt?**

Resuming means passing a saved session ID to the `resume` option (Python or TypeScript), so the agent gets its earlier conversation history back. Three situations come up often.

- **Following up on finished work.** The agent analyzed an auth module earlier, and now you want it to implement its suggestions without reading the files again.
- **Recovering from a limit.** The run ended with `error_max_turns` or `error_max_budget_usd`, and you resume it with a higher limit. A single-shot `query()` raises after that error result, so catch the error first.
- **Restarting your process.** You captured the ID before shutdown and want the conversation restored afterward.